**I'm rebuilding our Claude Enterprise MCP tunnel Compose file by hand. What are the exact arguments for the setup container?**

The `setup` service runs `PROXY_IMAGE` with the entrypoint `/setup`, belongs to the `setup` profile, and mounts `./data` at `/data`. Its command is `init` followed by seven flags.

```yaml
  setup:
    <<: *hardening
    image: ${PROXY_IMAGE:?}
    entrypoint: ["/setup"]
    command:
      - init
      - --api-url=https://api.anthropic.com
      - --output=dir:/data
      - --transport=relay
      - --tunnel-id=${TUNNEL_ID:?}
      - --tunnel-domain=${TUNNEL_DOMAIN:?}
      - --skip-token
      - --register-ca
    volumes:
      - ./data:/data
    profiles: ["setup"]
```

The variables come from `.env`, and `*hardening` refers to the settings block that all the services share. The setup component can create the certificate authority (CA) and server certificate, and add the CA with an Owner's setup token through the tunnel certificate API, which is in beta.